Get Artifact Activity is an organization analytics endpoint in the Claude API beta reference. It returns artifact-creation activity for a given day, and the results are broken out by MIME type, the label for a content format. The request is a GET to the following path.

```
GET /v1/organizations/analytics/artifacts
```